**Q: I've unzipped cli_project.zip from Claude Academy. I'm new to this, so what do I do before I can chat with it?**

Setup for the Model Context Protocol (MCP) chatbot starter project in "Building with the Claude API" takes three steps:

1. Add your Anthropic API key to the `.env` file.
2. Install the dependencies with UV, which is recommended, or with pip.
3. Run the starter application to verify that everything works.

For the third step, run `uv run main.py` from the project directory if you use UV, or `python main.py` with standard Python. A chat prompt appears when it starts successfully. The README included in the project has the full setup instructions.